**Separate vaults for separate `aud_tenant` values**

Vaults keep accounts apart when several sit behind one MCP server URL and agents use workload authorization grants (beta) in Claude Managed Agents. Give each account its own `wag` credential in its own vault, with `aud_tenant` set to the account's identifier. A session uses a single credential per server URL, so at session creation reference only the vault for the wanted account. The `auth` object for a sandbox vault could be:

```json
{
  "type": "wag",
  "mcp_server_url": "https://mcp.example.com/mcp",
  "aud_tenant": "acme-sandbox"
}
```